Lena, a platform developer at a game studio, has three IDs for abandoned experiments that Claude ran in Slack, and she wants to remove those records from her terminal.

Each ID names a Claude Tag session, the stored record of Claude's work in Slack. Her studio is on the Enterprise plan with the Compliance API enabled, so she can use its session delete endpoint, which is in beta. She puts a Compliance Access Key with the `delete:compliance_user_data` scope in `ANTHROPIC_COMPLIANCE_ACCESS_KEY` and sends this request once per session, replacing the ID at the end of the URL:

```bash
curl --request DELETE "https://api.anthropic.com/v1/compliance/apps/sessions/remote/cse_01SdWvXyZaBcDeFgHjKmNp9Q" \
  --header "anthropic-version: 2026-10-21" \
  --header "x-api-key: $ANTHROPIC_COMPLIANCE_ACCESS_KEY"
```

A `200` response confirms that the session is deleted. The deletion can't be undone, so Lena checks each ID before she sends it.